**Old advisor results in history, tool no longer declared: valid request?**

*I expected that every result block needs its tool listed.*

For Claude's advisor tool (beta, Messages API), the request is accepted. The historical `advisor_tool_result` blocks stay, and the model simply can't call the advisor in that request. Two conditions apply. No advisor call may be pending, meaning no advisor `server_tool_use` block is still missing its result. You must also keep sending the `advisor-tool-2026-03-01` header, which the API needs to accept those blocks. That header doesn't extend to thinking blocks. If the history has any, removing the tool invalidates them and can produce a 400 error, unless you set `thinking.block_binding.prefix_mismatch_behavior` to `"drop_block"` (beta header `thinking-binding-controls-2026-08-01`) from that request onward.